The Getty Images MCP server for Claude lists 17 tools in total on its Claude marketplace page. Four are search tools and five relate to licensing. The remaining eight are:

- `asset_grid_by_ids`
- `build_brief`
- `confirm_curated_set`
- `get_comp_image`
- `get_comp_video`
- `get_images_details`
- `get_videos_details`
- `show_selection`